Teams that have not enabled the Claude API beta `mid-conversation-system-clear-at-2026-08-21` can still nudge the model each turn and keep their prompt cache hits. The rule is to add and never remove, since deleting an old reminder changes the prefix that caching matches on. Old reminders therefore accumulate in the conversation. Each new one is written as an ordinary text block in the user message, positioned after that message's `tool_result` blocks, which carry the outputs of tool calls.